6:00 AM UTC is when the daily risk detection check, which reviews agent sessions for risky acts, runs by default in self-hosted Claude Managed Agents. A team that wants the check to follow another time zone can supply an IANA time zone name, and the times shown in emails switch to that zone too. One key covers both: `console.timezone`, with environment variable `CMA_CONSOLE__TIMEZONE` and default `UTC`. Apply the change after editing it.